Authenticated tunnel traffic might use Model Context Protocol (MCP) tools without authorization, and OAuth on each MCP server addresses that. The transport provider or another network intermediary might inspect payloads, which inner TLS from Anthropic's back end to your proxy prevents. An unauthorized client might try to reach the tunnel, and outer mTLS with IP validation between Anthropic and the transport provider blocks it. These three defenses are independent, and together they form the security layers of MCP tunnels, a research preview on Claude Platform.